**Saw that the Skills API left beta. So I can drop the beta header when I create an agent that uses skills?**

No, keep it for that call. Two separate APIs are involved. The Skills API, which manages your custom skill definitions, is out of beta and needs no beta header. Creating an agent is a Claude Managed Agents operation, and it uses `managed-agents-2026-04-01` whether or not the agent's `skills` array references a custom skill. In the TypeScript and Python SDKs, agent creation is `client.beta.agents.create`, under the beta namespace. A typical flow therefore mixes both cases: define the custom skill through the Skills API with no beta header, then create the agent with `managed-agents-2026-04-01` and reference the skill by its `skill_id`.